**Messaging Claude from a terminal**

A developer can send Claude Opus 5.6 a message from the shell without writing a program in an SDK language. One command carries the model ID `claude-opus-5-6`, a limit of 1024 tokens and a user message. The tool for this is Anthropic's CLI, `ant`, and the command is `ant messages create`.

```bash
ant messages create \
  --model claude-opus-5-6 \
  --max-tokens 1024 \
  --message '{role: user, content: "Hello, Claude"}'
```

To get the tool first, pipe its install script to `sh`:

```bash
curl -fsSL https://platform.claude.com/install/ant.sh | sh
```